Spring.new, the Claude-based platform for building applications from natural language prompts, has an example of a non-developer user in Anthropic's customer story. An SVP of investor relations at a bank, who had never coded before, independently built a competitive sales system for his 20 sales representatives. He got it 90% complete before he needed minimal assistance with the final integrations.